**Q: I remember Claude Code leaving config backup files right in my home folder. I looked there today and can't find new ones. Did it stop making them?**

You are looking in the old location. Claude Code 2.1.47, released February 18, 2026, moved config backup files out of the root of the home directory and into `~/.claude/backups/`. The stated reason was to reduce clutter in the home directory. To see what is in the newer location, list that folder:

```bash
ls ~/.claude/backups/
```

Any script or habit of yours that expects the backups directly in the home directory root reflects how versions before 2.1.47 behaved, so point it at `~/.claude/backups/` instead.